`invalid_grant` appears in the logs of a veterinary records product each time one clinic's administrator clicks "Reconnect." She sees the approval page and accepts, yet no new credentials arrive.

The product uses Linked billing, in beta on the Claude API, which bills requests to a customer's Claude organization through a connection to one of your user profiles. This clinic's connection has the scopes `billing:attribution offline_access`. When a customer approves exactly those scopes a second time, the code exchange (trading the approval code for tokens) answers with `invalid_grant` and leaves the connection as it was. More clicks won't change the result.

New OAuth tokens for such a connection take two steps: unlink the customer, then have them link again. A connection holding `billing:attribution` alone behaves differently: a repeat approval returns the same connection ID and a new access token.